A changed account default, or a query's intent turning up among a repository's saved knowledge, can each result from ordinary use of a Graphify workspace through Claude. Workspace selection can alter the default. Query intent can be stored as repository memory by some queries, on the condition that trail capture is enabled. The Claude Marketplace listing for the Graphify plugin notes both behaviors.